During a protocol-writing workshop, a postdoctoral fellow asks whether anything stops a government authority from forcing a research team to reveal who took part in a trial. The instructor opens the FDA clinical protocol template from the clinical-trial-protocol skill in Anthropic's anthropics/healthcare repository.

Under Section 10.1.3, Confidentiality and Privacy, the template introduces the Certificate of Confidentiality (CoC). It says that for some studies a CoC may be necessary; it does not call for one in every study. According to the template, a CoC protects researchers and research institutions from being forced to provide identifying information on study participants to any federal, state or local authority. The protection thus covers the institution as well as the individual researcher. The template's example paragraph on the certificate is marked "if applicable," so the fellow would keep it only for a study that uses one.